Kwame leads a team that sells payroll software to mid-sized manufacturers. He worries that automated plans will suggest generic next steps that ignore what his team sells and whom it sells to.

The synthesis step of the `generate-account-plan` command covers this case. The command belongs to the partner-built Common Room plugin in Anthropic's `anthropics/knowledge-work-plugins` repository. In synthesis, Claude combines all gathered data into a structured account plan. When the user's company context is available, Claude is told to tailor three parts of that plan to the user's product and ICP (ideal customer profile):

- the executive summary
- the opportunities
- the action items

For that context, the command points to `references/my-company-context.md`. The tailoring is conditional on the context being available, so Kwame's first check is whether his team's company context is in place.